A restaurant group's operations lead, Anton, wants managers to ask, "Given what's in the walk-in right now, which specials can we run tonight?" A dashboard shows the stock but cannot reason about it. Claude can reason, but by default it knows only its training data.

Applications like this, needing both AI reasoning and access to current information, are a fit for tool use. The feature turns Claude from a static knowledge base into a dynamic assistant that works with live data and external systems. Anton's developer sends the manager's question with instructions on how to get inventory data. Claude requests the specific stock details it needs, the server fetches them from the inventory database, and the application sends them back. Claude then produces a complete answer from the manager's question and the live stock data.